**How long should SKILL.md be in Claude Code?**

Aim for fewer than 500 lines. That is the recommended size for the `SKILL.md` file of a Claude Code skill, which is the required file holding the skill's instructions. When you're approaching that length, move the detailed reference material into separate files in the same skill directory, such as `reference.md` for API details or `examples.md` for usage examples, and link to them from `SKILL.md`. Those files load only when Claude needs them, whereas the content of `SKILL.md` enters the conversation whenever the skill is invoked.